**Getting dates and wait times into a Claude Opus 5.6 plan**

*I'm a project lead generating release plans with Claude. The output lists tasks but has no schedule and no soak time between stages. How do I fix that?*

Request the schedule explicitly. Plans written by Claude Opus 5.6 might leave out timelines and waiting periods, such as the pauses in a rollout. Its time estimates for a task it is given also usually assume that the model is doing the work. The remedy has two parts: ask for a timeline, and state who will carry out the work. For example:

```text
Plan this release with a timeline. Two engineers on my team will do the work. Include the waiting periods between rollout stages.
```